Oluwaseun set up a chime for the moments when Claude Code, running in his terminal, needs his approval. The chime comes several seconds late, and it stays silent for as long as he keeps typing.

That timing is how the `permission_prompt` type of the `Notification` hook behaves. It fires when Claude needs approval for a tool use or for a sandboxed command's network request. In terminal sessions, the network-request case requires Claude Code v2.1.246 or later. A timer starts when the permission prompt appears, every keystroke defers it, and the hook runs once he hasn't typed for about six seconds.

```json
{
  "hooks": {
    "Notification": [
      {
        "matcher": "permission_prompt",
        "hooks": [
          { "type": "command", "command": "/path/to/permission-alert.sh" }
        ]
      }
    ]
  }
}
```

If he wants the sound at the instant Claude asks for permission to use a tool, the right event is `PermissionRequest`, which runs immediately.